A long Slack thread has finally settled what the customer announcement should say. Normally Beatriz, who handles customer communications, would open a blank document and rebuild the message from forty replies, then trim it to size.

Claude Tag can produce a send-ready draft from the discussion. She asks in that same thread and names three things: the format, the length, and the source the draft should match.

```text
@Claude turn this thread into an announcement draft I can send to the customer list. Keep it under 200 words and match the messaging doc linked above.
```

Here the format is an announcement, the length is under 200 words, and the draft must match the messaging doc that a teammate linked earlier in the thread. The draft lands in the thread. The same prompt shape produces a decision doc or a status memo when she names one of those as the format.